**Troubleshooting Auto mode behind a gateway in Claude Desktop v6.28899.2**

These entries apply to third-party (3P) deployments of Claude Desktop after the v6.28899.2 release of 2026-11-19. Auto mode, the default mode in Code, relies on a safety check to decide on Claude's actions.

*Code waits five minutes, then the turn ends.* A breaking change in this release moved the safety check on Gateway connections to the gateway's provider. When no result came back, Code waited five minutes for someone to pick Continue and then ended the turn. The remedies were to check the gateway or to set `inferenceGatewayAutoModeServerChecks` to `false`.

*The turn fails with a 401 or 404.* From this release, Auto mode requests on Gateway connections carried session details such as rules, folder paths, a user name and Git state. A gateway that refused them with a 401 or 404 caused the turn to fail. A value of `false` in `inferenceGatewayAutoModeServerChecks` avoids the failure, but only until Claude Code drops the built-in check.

*A Claude apps gateway won't start.* Where a Claude apps gateway serves the settings, sessions used the provider's check, and the key above doesn't belong in `gateway.yaml`: adding it keeps the gateway from starting. To avoid the check in that setup, set `autoModeEnabled` to `false` in each policy, which turns Auto mode off.

*"Prompt is too long" ends a session.* The release improved recovery in Cowork, Chat and Code when one reply's tool results overfilled the context window. Claude compacted without the largest results and went on, or the next message worked. Some gateways, scheduled tasks and very large PDFs could still end the session.